Harvest week pushes up the traffic of a crop-scouting assistant, and a vineyard manager emails its vendor every morning for a spending figure. The vendor has been replying with estimates from its own logs.

The vineyard can see the numbers directly. It pays through Linked billing (Claude Platform OAuth, beta), which bills the app's Claude API requests to the vineyard's Claude organization. Its Linked platforms page in the Claude Console, https://platform.claude.com/keys/linked-platforms, is open to members of that organization with the Admin or Billing role. The page displays two things at different speeds:

- The app's spend this month, against the vineyard's cap, appears within about a minute.
- The app's cost and usage this month refresh every few hours.

For a near-current reading, the manager looks at spend against the cap. A manager with neither role asks a colleague who has one.